The Files API enforces one size limit per file and another per organization. This Claude Platform feature, which keeps uploaded files for Messages API requests to reference, accepts a file of at most 500 MB. Total storage is capped at 1 TB, and that figure applies to the organization as a whole. An upload plan has to respect both numbers: small files still add up toward the 1 TB total, and spare storage doesn't raise the 500 MB maximum.